Surprise bills and surprise commits are the two things a freelance developer wants to avoid while speeding up a client's invoice-extraction service on the Claude API.

The claude-api skill's `/claude-api latency-optimize` workflow treats spending and committing as separate approvals. Nothing billed runs without a yes. If the freelancer names a budget, it covers every run inside that amount and nothing beyond it. Commits and branch switches happen only after asking, even when the request already allowed edits to the working tree. The same care applies to sibling workflows such as `cost-optimize`, which deals with spend: agreeing to start one only starts it, and its sign-offs and billed runs still need their own yes. Stating a budget at the outset lets the timing runs within it proceed while anything further waits for approval.